**Q: I've integrated a few MCP servers before. My understanding is that the freee plugin for Claude also ships documentation on how to call the freee API. Is that right?**

That's right. The marketplace listing on claude.com says the official freee plugin comes with API references and task recipes for working with freee products through the freee Remote MCP server. The Japanese half of the description calls it a skill for operating the freee API via MCP (the Model Context Protocol) and names two things that it provides. One is a set of detailed API references. The other is a guide to making API calls using freee-mcp, which is one of the two components the plugin's skill works with, alongside freee-sign-mcp.